**My deploy script treats External Storage status `active` as proof that data is flowing into our bucket. Is that a safe signal?**

It isn't. In Enterprise Frontier Safeguards (EFS, in beta), External Storage is Anthropic's record of your bucket, and its status becomes `active` after a successful Admin API attach. The attach itself doesn't take effect right away.

Before the workspace carries traffic that you need stored in your Google Cloud Storage bucket, send test requests with no sensitive data and confirm that new objects arrive. Then wait 10 more minutes, because Anthropic's servers don't all pick up the change at once. If another workspace already writes to the same bucket, new objects don't show that this attach took effect, so ask your Anthropic account team before sending real traffic.